**What basic details does the Claude for Legal company profile ask for first?**

Five fields open the Company Profile template that Anthropic's Claude for Legal plugins share: practice setting, name, industry, what the organization sells or delivers, and size. After the practice setting, they appear as follows:

```
**Name:** [Company or firm name]
**Industry:** [What the company does / the firm's primary practice areas]
**What we sell / deliver:** [Products, services, who to — or "N/A, law firm"]
**Size:** [Employee count / lawyers / relevant headcount]
```

A law firm lists its primary practice areas under industry and can answer "N/A, law firm" for what it sells. Size can be an employee count, a number of lawyers or another relevant headcount.